Local storage in Claude for M365 is scoped to the browser profile. It holds the add-in's settings, onboarding and terms flags, the active sign-in profile, a per-installation identifier, and a one-way hash of the user's Entra ID object ID. Chat history can be keyed to either the identifier or the hash. Where sensitivity label checks are on for the organization, local storage also contains the IDs of the linked Microsoft Entra tenants, the IDs of the labels the organization blocks, and when the add-in last checked them.